**Questions and answers on Claude Cowork for mobile and web**

*When was it announced, and who got it first?*
Anthropic announced on July 7, 2026 that Claude Cowork, the product in which Claude carries out tasks a user hands it, was coming to mobile and web so that sessions and files follow the user on any device. The beta was to reach Max users first and roll out over several weeks, with other plans after that.

*Who makes the decisions while Claude is working?*
The user does, by Anthropic's account. When a call comes up that only the user can make, Claude asks, and the question arrives on the user's phone. A draft can be redirected mid-meeting and Claude continues from there. Anthropic's wording is "Nothing ships until you've reviewed and approved it."

*Has anyone described switching devices in practice?*
Armmand Hosseini, in Customer Success at Ramp, reported building a dashboard with Cowork to track clients while traveling. Hosseini began on a laptop and resumed the session on a phone while waiting for a bag, and said, "It just held the thread."

*Did usage limits change with the launch?*
Anthropic marked the launch by extending doubled Cowork usage limits through August 5, saying this left plenty of room to try bigger tasks.